**What Microsoft Foundry users had to deploy for Claude Code 2.1.332**

Deploying `claude-sonnet-5-5`, or else pointing `ANTHROPIC_DEFAULT_SONNET_MODEL` at an already deployed model, was the step asked of Microsoft Foundry users when their default model moved to Sonnet 5.5. In the same change set, Foundry's `opus` alias began resolving to Opus 5.5, and `sonnet` resolved to Sonnet 5.5 on both Foundry and Google Cloud's Agent Platform, while Amazon Bedrock kept Sonnet 4.5 for `sonnet`. These were the mappings of Claude Code 2.1.332; version 2.1.354 later changed Foundry's default to Sonnet 5.6.